When an exact, byte-for-byte repeat of a Claude API request reports `cache_read_input_tokens` of zero, no tokens came from the prompt cache on that repeat. A test script should treat this result as a failure and signal it through a non-zero exit code. That is the failure condition of a cache probe, the two-request script for checking caching where usage history is unavailable.